HTTP 400 responses that begin once a dollar amount chosen by your own admin is reached, and that last until 00:00 UTC on the first of next month, come from a budget control on Claude Platform on AWS. Raising or removing the amount ends them sooner. The stop isn't exact: spend is calculated at list prices and can lag by about 2 hours, and usage beyond the amount (or beyond the tier cap) is still billed. Admin-role users configure these monthly spend limits, in US dollars below the tier cap, per organization or per workspace at `platform.claude.com/spending/spend-limits`.